Every support ticket at Marco's shop triggers two calls: one to open a conversation with the agent and another to send the customer's question. Since the question is known from the start, the second call looks unnecessary to him.

With Claude Managed Agents, he can pass `initial_events` to `sessions.create`. The session is created already running, so the session and its first turn start in one request. In the Python SDK:

```python
session = client.beta.sessions.create(
    agent=agent.id,
    environment_id=environment.id,
    title="Support ticket",
    initial_events=[
        {
            "type": "user.message",
            "content": [{"type": "text", "text": "Summarize this ticket: ..."}],
        }
    ],
    betas=BETAS,
)
```

`agent` and `environment` (the container where the agent's tools execute) are resources he created earlier, and `BETAS` is his list of beta names. The request returns as soon as the turn starts, so he reads the agent's reply from `client.beta.sessions.events.stream`.